**Decision guide: authenticating to Claude in Amazon Bedrock**

Claude in Amazon Bedrock, the Messages API on the `bedrock-mantle` endpoint, accepts three kinds of authentication. Your security requirements and your software's abilities decide among them.

**Do you want long-lived access with the strongest security?** Choose a Bedrock service role with AWS-managed keys, which is the recommended path. The work splits in two. An administrator creates the role and gives developers the `iam:PassRole` permission on its ARN. The developer passes the role, and Bedrock assumes it on the developer's behalf at call time.

**Should people sign in through a corporate identity provider?** Choose IAM assumed roles, which provide identity-federated access. A developer first authenticates with the provider and then assumes the IAM role. AWS STS issues temporary credentials, and the developer signs requests with them. No session runs longer than 12 hours.

**Is your software unable to sign requests?** Choose a bearer token, known in AWS terms as an Amazon Bedrock API key. It calls the endpoint with no AWS request signing. AWS advises signing with temporary AWS credentials wherever that is possible, which puts tokens last among the three paths.

If you reach the third choice, a further decision follows between short-term and long-term tokens. A short-term token is valid for at most 12 hours. A long-term token remains valid until its expiration date, or forever when none is set, and AWS recommends that type for exploration alone.